Which ranges belong in an IP-based egress rule for MCP tunnels in Claude Enterprise? The tunnel client and the setup component connect to Anthropic, so a firewall that matches on addresses instead of hostnames must permit TCP port 443 outbound to Anthropic's ranges. The right ones are those marked as inbound on Anthropic's IP addresses page, even though the rule you write is an outbound one.